**Q: The QuickDesign skill already names its models in the docs, so Claude can just treat that list as fixed and skip checking, can't it?**

No. QuickDesign's model registry, the set of models the service currently offers, is database-driven and changes over time as new providers arrive, versions are retired and tiers are repriced. For that reason the QuickDesign CLI skill tells Claude: "Don't hardcode model assumptions". When Claude is choosing between alternatives, it is supposed to query the registry first. The skill's pre-flight phase, which checks which models are alive in the registry, uses these two commands:

```bash
quickdesign video models
quickdesign cost --category video
```